# Reading an MCP extension repository: a guided tour

The directories of an `ext-<area>` repository tell an implementer what state each Model Context Protocol (MCP) extension is in. This tour follows SEP-3392 (Extension Lifecycle, created 2026-09-25), with placeholder names.

```
specification/
  stable/
    <name>/
      2026-07-28/
      draft/
  archived/
    <other-name>
```

**`stable/<name>/2026-07-28/`** is a published revision, named after the core protocol revision it is keyed to. Treat it as immutable. Should its text change, the edit may only be an editorial fix that alters no implementation's requirements; such fixes are allowed at any time. The `draft/` directory sits beside it.

**Presence under `stable/` does not rule out deprecation.** A Stable extension that an Extensions Track SEP has deprecated stays in this directory until its removal, and only then goes to `archived/`. That deprecation is bound by the requirements, minimum window and Tier 1 SDK obligations that SEP-2596 lays down for core features.

**`archived/`** holds extensions that ended and extensions that were promoted to Core. Each keeps its name, identifier and history, and a notice at the top gives the reason for archiving.

A promoted extension arrives here later than one might expect. When the promoting SEP reaches Final, its text enters the core draft, while the extension holds its stage until the core revision R that contains the feature is released as Current. The archived copy then points to the core section and the SEP, and its final revision still defines behavior for protocol revisions before R. Further changes are made to the core specification.

The Core Maintainers archive the repository itself when all its extensions are archived; an `experimental-ext-<name>` repository is archived in one piece.